**Registering a Python hook before Write and Edit calls**

To run Python code before every Write or Edit tool call in the Claude Agent SDK, start with an async function of three parameters, such as `async def protect_env_files(input_data, tool_use_id, context)`. Wrap that function in a `HookMatcher` with `matcher="Write|Edit"`, list it under `"PreToolUse"` in the `hooks` argument of `ClaudeAgentOptions`, and hand the options to the client with `ClaudeSDKClient(options=options)`. All of these names are imported from `claude_agent_sdk`.

```python
options = ClaudeAgentOptions(
    hooks={"PreToolUse": [HookMatcher(matcher="Write|Edit", hooks=[protect_env_files])]}
)
```